**Why the old Claude Code SDK entrypoint disappeared**

Developers who relied on the legacy SDK entrypoint in Claude Code lost it on October 21, 2025, when version 2.0.25 took it out. Getting SDK updates after that point meant migrating to a different package. The groundwork came about three weeks earlier, when Claude Code 2.0.0 (September 29, 2025) announced that the Claude Code SDK would be called the Claude Agent SDK. The package named as the destination was:

```
@anthropic-ai/claude-agent-sdk
```